**How Upload File treats the part's `filename`**

The `filename` of the `file` form part in a Claude API upload (`POST /v1/files`) is not always stored exactly as sent. The endpoint keeps only its final path component, so a `filename` of `reports/document.pdf` becomes `document.pdf`. If the `filename` is absent or empty, the API substitutes `unnamed` and appends the extension that corresponds to the file's stored `mime_type`. That extension is added only when it is known.